A business student writing a report on European consultancies wants an example of a large firm that has built its main service around an AI model, and she needs the basic profile first: where it is based, how big it is, and whom it serves.

JAKALA fits the brief. It is a data and AI company headquartered in Milan, with more than 3,600 people across 30+ countries. Its clients come from banking, insurance, luxury hospitality, telco, cruise, and education. Anthropic's customer case study, titled "JAKALA brings production AI agents to enterprise clients across Europe with Claude," lists the company's industry as professional services, its size as large, and its location as EMEA. The product named in that study is the Claude Agent SDK, on which JAKALA builds the production agents it deploys in client environments.